**My document generator ran with thinking off and `max_tokens=8192`. I figured the same cap would be fine on Claude Sonnet 5.6 at low effort. Wrong?**

Yes, raise it. Thinking on Claude Sonnet 5.6 takes time and consumes output tokens, so code that ran without thinking needs extra room even at `low` effort:

| Use case | Add to `max_tokens` |
| --- | --- |
| Coding, agents and documents | About 16,000 |
| Classifiers | About 1,024 |
| Chat and support | About 1,024 |

A document workload starting from 8,192 lands at roughly 24,192. That number triggers a second requirement: when the limit is greater than 21,333, the SDK requires you to stream the response. Your generator therefore needs the higher cap and a switch to streaming. A call that started at 4,096 would end up near 20,000 and stay under the threshold.